**Admin consent for Claude for Intune**

Admin consent for Claude for Intune, the managed Claude iOS app, is an approval granted by an admin in the organization's Microsoft Entra tenant. Every organization needs it before employees can sign in. The consent does two things: it approves the permission the app uses to work with Microsoft Intune app protection, and it registers the app in the tenant so it can be selected in a Conditional Access policy. Employees signing in with "Continue with Microsoft" do not grant this consent.